# One long session, four adjustments: tuning compaction on demand in the Claude API

Picture a trip-planning assistant whose conversations stretch over many turns. Left alone, the history heads toward the limit of the context window, and response quality degrades as it grows. The developer adopts compaction on demand, a Claude API beta in which the application requests a summary of older turns and swaps in the returned compaction block. The first version summarizes everything while the user waits. Four refinements follow.

**Recent turns.** Users refer to the exact wording of the itinerary from a moment ago. The developer keeps the last few turns word for word, so the summary spans only the older ones. (Compaction at a token threshold, the other beta kind, reaches the same result by pausing after compaction and reinserting turns.)

**No waiting.** The summary request moves to the background. The chat continues, and the block goes in when it arrives. This option combines with keeping recent turns.

**Thinking.** The assistant runs on a model with preserved thinking and sends thinking blocks back. Since it also keeps recent turns and compacts in the background, the conditions under which kept turns retain their thinking now apply; either option alone would have been enough to bring them into play. An application that never returns thinking blocks can ignore those conditions.

**A better summary.** The default summary omits the traveler's seat preference, which a later booking turn needs. The developer writes a summarization prompt that asks for such preferences, knowing that it replaces the default prompt.

Hours later the conversation, now starting with a compaction block, is long again. The application compacts it a second time.